**`blocked` and `ask` in the desktop app's local and SSH sessions**

`blocked` and `ask` are the per-tool controls an organization sets on claude.ai connectors (MCP servers from claude.ai), and the Claude desktop app's local and SSH sessions treat them differently. The app removes `blocked` tools before it delivers a connector to Claude Code. The `ask` setting never reaches Claude Code in these sessions, so Claude Code applies the session's ordinary permission rules to those tools instead of prompting on every call.